**I appealed a refused plugin version in Anthropic's directory. My teammate wants to merge more work to the tracked branch while we wait. Any harm in that?**

Yes, if you care about the appeal. A refusal stops one specific version, and your appeal concerns that version. Should Anthropic agree with you, that version gets published. But a new commit replaces the version, and at that point the appeal no longer applies.

So if you want the refused version itself to go live, keep new commits off the tracked branch (the one the directory checks for new versions) until the appeal is answered. Replies show on the appeal's case page in the developer portal at claude.ai/directory/manage.